**`invalid_client` and the Client authentication history**

`invalid_client` from the pushed authorization request (PAR) or token endpoint of Claude Platform OAuth (beta) has two causes: an unknown client ID, or a client assertion that failed a check on its claims. A client assertion is the short-lived JWT that your identity provider signs to authenticate your app. **Client authentication history**, on your app in the Claude Console, names the failed check. The revocation endpoint returns `invalid_client` too when it can't authenticate the app, but that history doesn't record it, so compare the assertion against the required claims yourself.